Whether Anthropic handles mailbox content depends on which inference endpoint receives the prompt. Amazon Bedrock and Vertex AI keep that content from reaching Anthropic, and so does an LLM gateway that routes to one of them. On Microsoft Foundry, the Claude models are operated by Anthropic, which processes prompts in the role of an independent processor for Microsoft. These are third-party platform connections of Claude for Outlook, the Outlook add-in, which sends each prompt to the configured endpoint and nowhere else.